Working from a café with patchy Wi-Fi, QA engineer Renata sends a quick instruction to a test-fixing task in the cloud. Instead of confirmation, she sees `Couldn't verify your organization's policy for cloud sessions. Check your network connection and try again.`

Before `claude --cloud <session-id>` delivers a message, Claude Code needs the organization's policy. If that policy hasn't finished loading, Claude Code refuses the send rather than assume cloud sessions are allowed, and shows this message. Renata checks her connection and retries the command.

A related message covers the case where loading the policy actually failed. It begins with `Cloud sessions aren't available:` and continues with a cause that says how the load failed. With that one, the step is to act on whatever cause it names.